**15-minute waits on Amazon Bedrock requests**

Waits of up to 15 minutes, along with less retrying, became the behavior of certain Amazon Bedrock requests in Claude Code on December 21, 2026, with version 2.1.354. The affected requests are those sent with betas off or after a failed stream, unless `CLAUDE_CODE_RETRY_WATCHDOG` is set. To reverse the change, set `CLAUDE_STREAM_IDLE_TIMEOUT_MS=300000`.